**Encryption key** is the workspace setting in the Claude Console where a customer-managed encryption key (CMEK) gets attached on Claude Platform, and the attachment is irreversible. With the workspace selected on the Data retention page, choose the key there and click **Save**. Next, select the checkbox stating that you have read the CMEK documentation and click **Confirm**. The Console responds with **Workspace settings updated.** Your cloud provider's audit log records Anthropic's calls to the key once the key takes effect.